**Just saved an OpenTelemetry destination in the Claude Console. How do I confirm it works?**

Click **Send test** on the destination's page, which opens after you save. The test sends a span to the endpoint you configured for Claude API traces. A message then tells you either that the destination received the test span or how the delivery failed.

Follow that with a check on the receiving side. Open your observability platform and look for a span named `anthropic.test`. Finding it there confirms that the test span arrived in the place where you plan to view your Claude API traces.